**Q: We sent a newsletter a while back that I really liked, and I'd love to reuse it instead of starting from scratch. I think the ActiveCampaign plugin for Claude can copy an old send. Can it?**

Yes. Copying a past send is one of the listed uses of campaign-strategist, the component of the ActiveCampaign plugin that plans, generates, edits and troubleshoots email campaigns. Rewriting an existing campaign is also among its uses, which fits if the earlier wording needs to change. Beyond reuse, campaign-strategist is meant for creating or drafting a campaign, planning email content and choosing audiences.